The MCP Financial Services Interest Group (FSIG), part of the Model Context Protocol community, initially meets monthly, for up to 60 minutes. That schedule is a starting point. The group's Facilitators may revisit the cadence if recurring topics, sustained interest or the volume of proposed agenda items warrants more frequent meetings.